Deciding whether to fix a bucket yourself or escalate comes down to the wording in the Claude Console. Assume your Enterprise Frontier Safeguards (beta) Amazon S3 bucket has no fixed role names. Contact your Anthropic account team when you read that the bucket can't store Cases and transcripts, that storage can't be attached for transcripts yet, or when a single check beginning "Another organization's External Storage" is all that failed. Otherwise, correct the listed checks and save once more. This split applies to refusals under the **Safety Case and Transcript storage** setting.